**How to get a picture-first explanation with the eli5 plugin**

The eli5 plugin is a community plugin kept in the GitHub repository anthropics/claude-plugins-community. Its one-line description is "Explain any topic like I'm 5." These steps cover finding it and using it.

**1. Check where to install from.** The anthropics/claude-plugins-community repository is deprecated, and it will be archived and then deleted. Its README directs people to claude.ai/plugins to find plugins instead. It also warns that plugins installed from this marketplace may stop loading and should be installed again from claude.ai/plugins.

For reference, the repository documents these Claude Code commands, which add the marketplace and then install a plugin from it by name:

```bash
claude plugin marketplace add anthropics/claude-plugins-community
claude plugin install <plugin-name>@claude-community
```

The deprecation warning applies to anything installed this way.

**2. Type the slash command and a topic.** A slash command is an instruction that begins with a forward slash. For eli5, the command is `/eli5`, and the topic to be explained comes right after it. The plugin's own example asks about DNS:

```
/eli5 how does DNS work
```

**3. Look at the result.** The plugin answers with an HTML artifact. That artifact relies on big pictures and contains very few words, and it is written for someone who knows nothing about the subject. In the example above, the intended reader has no prior knowledge of DNS at all.